NVIDIA OpenShell's policy advisor guide, as included in the `openshell-policy` quickstart of Anthropic's claude-quickstarts repository, carries the notice "Copyright (c) 2025-2026 NVIDIA CORPORATION & AFFILIATES". Its two files are licensed under the Apache License 2.0. The text of that license is in a file called `LICENSE`, which sits beside the guide in `sandbox/openshell-skills`, and the quickstart also refers readers to the `NOTICE` file at the project root.